**The custom /data-room-review skill**

`/data-room-review` is a custom skill that you create from a diligence task in Claude Cowork. Tell Claude your rules, such as your summary format and the provisions you flag on every deal, then send:

```
Make what we've done in this task so far into a skill called /data-room-review.
```

Review the skill, and save it if Claude hasn't already. Sharing it with teammates lets the corporate team run the data room the same way, so the issues list reads consistently.